A director of engineering at an e-learning company asked his teams to write standing instructions for their coding agent three months ago. People say it feels better, but Ravi wants evidence firmer than a feeling.

The instructions live in CLAUDE.md, the context file Claude reads at the start of every Claude Code session, and two measures apply to it. The leading indicator, which gives the earlier signal, is how often Claude repeats a mistake that CLAUDE.md should have caught. Corrections or changes to the file should be tracked within the Git history. The lagging indicator, which shows up later, is the time to first merged PR for a new member of the team, taken from PR history. Ravi can ask each team to count repeated mistakes alongside the file's Git history, then look up how long recent joiners took to get their first pull request merged.